A developer at a recipe-planning startup has just finished signing up to use Claude through her company's AWS account, and she wants a checklist before writing any request code. Claude Platform on AWS, the Anthropic-operated offering that uses AWS for authentication and billing, has a fixed set of prerequisites. Her AWS account must be active and subscribed to Claude Platform on AWS. The AWS CLI has to be installed and configured. Outbound web identity federation, an AWS STS capability, must be turned on for the account, which is a one-time step. She needs her workspace ID, which begins with `wrkspc_`. Finally, her IAM principal needs `aws-external-anthropic:CreateInference` on the workspace together with `sts:GetWebIdentityToken` and `sts:TagGetWebIdentityToken`. If she authenticates with an API key, the principal also needs `aws-external-anthropic:CallWithBearerToken`.